**Precision and recall under a conservative review prompt**

Precision is the fraction of reported findings that are real bugs, and recall is the fraction of real bugs that get reported. When Claude Sonnet 5 reviews code under a conservative prompt, one that says for example "be conservative," the two can move in opposite directions. Precision typically goes up, while measured recall can go down. This can happen even though the underlying bug-finding ability of Claude Sonnet 5 has improved.